"No exception, so the menu is complete" was the rule in a restaurant's menu-publishing script, written in Python around Claude Opus 5.6. Then a menu went live without its desserts. The publishing tool uses `eager_input_streaming`, the Claude API option that streams a tool's input while Claude generates it and ends server-side validation of that input.

The rule fails because the Python SDK raises `ValueError` in one case only: tool-input JSON that it cannot parse at all. Its parser is tolerant of everything else. Input that was cut off returns as a partial object, and malformed JSON can return as a silently truncated object. Neither case raises.

A clean stream therefore proves little. Before publishing, the script checks `stop_reason == "max_tokens"` to detect truncation, and it validates the parsed input to catch a silently shortened object. The `ValueError` handler stays for the unparseable case.